**Looking for a way to set thinking for the summary alone**

A developer running long conversations on the Claude API may want the summary step to think differently from normal turns. No separate switch exists for it. The summary call takes whatever `thinking` the request specifies, and `max_tokens` bounds it. Those two request fields therefore govern the summary, whether it's produced by a `compact_20260112` edit or by the `compaction` field.